**An alternative to enabling 30-day retention, for internal use**

Covered Models, such as Claude Fable 5.2 and Claude Opus 5.6, normally need 30-day data retention. Enabling that retention in a workspace is one option for an organization on legacy zero data retention (Legacy ZDR), and an application process is another. It is open to organizations that hold Legacy ZDR already, concerns internal use, and extends to supported Covered Models. Claude Models on Google Cloud (Anthropic managed), Claude Platform on AWS and the Claude API all fall within the application. What the organization applies for is called a data retention exemption.